**Decision Guide: Is Perseus Vault a Fit?**

Perseus Vault — Persistent Memory for Claude appears among the plugins on the Claude marketplace (claude.com). The four questions below match common selection criteria to what its listing claims.

**Should memory outlast a single session?** That is the plugin's core function: it gives Claude durable memory across sessions. The listing pitches it as persistent, deterministic memory for AI agents, under the tagline "They guess, we remember."

**Is a tool that runs locally preferred?** By the listing's account, Perseus Vault is fully local. Three specific claims back that label: it never phones home, it has no telemetry, and it is air-gapped by default. Each of these is the listing's own statement about the product.

**Which application will the agent run in?** Perseus Vault offers its features as tools over MCP, the Model Context Protocol, and an application that can use such tools is called an MCP host. The listing says it works with any such host. A developer who uses Cursor rather than Claude Code would find both named as compatible, as are Claude Desktop, Hermes Agent and Perseus.

**Does the memory need a lifecycle?** Stored items, called entities, go through a lifecycle in Perseus Vault. Ebbinghaus decay, auto-promotion and archiving are the parts that the listing names, and it groups them under the heading "Agent-first design."